Three Claude models share the work in a furniture-assembly helper: Haiku for quick part lookups, Sonnet for step-by-step guidance and Opus for tricky repairs. The team wants every route able to condense a long chat when a customer finishes a stage.

On-demand compaction, a beta Claude API feature that summarizes a conversation when the application asks (header `compact-2026-09-04`), requires a model that supports it. Within these three families the supported IDs are:

- **Opus:** `claude-opus-4-6`, `claude-opus-4-7`, `claude-opus-4-8`, `claude-opus-5`, `claude-opus-5-5`, `claude-opus-5-6`
- **Sonnet:** `claude-sonnet-4-6`, `claude-sonnet-5`, `claude-sonnet-5-5`, `claude-sonnet-5-6`
- **Haiku:** `claude-haiku-5-5`

The lookup route therefore needs `claude-haiku-5-5`, the one Haiku entry. Several Fable and Mythos models support the feature too. To confirm a model programmatically, the team can call the Models API with the beta header and read `capabilities.compaction`.